**Technical Briefing: The Helena by Enrich Labs Connector for Claude**

*Subject.* Helena by Enrich Labs is a Claude marketplace plugin whose connector gives Claude access to a marketing agent called Helena. This briefing summarizes what the listing says about the connector's interface, its inputs, its execution ability and one exclusion.

*Interface.* Only one tool is listed:

```
send_turn
```

Every reply from Helena carries four things:

1. the final answer;
2. relevant links;
3. the actions and tools that were used;
4. a `sessionId`, which is an identifier for continuing the conversation.

*What the agent works with.* Helena operates on the brand and the integrations that are already connected to the user's Enrich Labs account. The word "already" places those connections on the Enrich Labs side, ahead of any request made through Claude.

*Command execution.* Apart from its marketing functions, the connector is able to run arbitrary shell commands. These commands execute inside an isolated sandbox, and that sandbox has outbound network access. Both properties are stated together in the listing, so the isolation should not be read as meaning that the sandbox is cut off from the network.

*Exclusion.* AI generation of images, video or audio is not provided by the connector. The listing names all three media types in this exclusion.